Figure 3 in the S&P Global earnings-preview-single skill's report is the Revenue Growth y/y % bar chart, and it has a rule about which quarters it shows. A quarter is included only when both its current data and its year-ago data exist. Of the 8 quarters fetched, that is typically the most recent 4. Quarters where year-over-year growth cannot be computed are left out, so the chart should have 4 bars, not 8.